Thomson Reuters selected Claude after extensive evaluation against both automated benchmarks and human expert benchmarks, according to Anthropic's case study. Its decision to deploy Claude in Amazon Bedrock came from three key factors. First, Anthropic's focus on safety aligned with Thomson Reuters' values. Second, Claude consistently met the company's rigorous standards. Third, running Claude in Amazon Bedrock provided significant enterprise advantages.